**An experiment in my lab keeps failing. If I bring it to the scientific-problem-selection skill, what information should I have ready?**

Be prepared for three follow-up points. The "Troubleshoot a Problem" option of this skill, part of the bio-research plugin in Anthropic's anthropics/knowledge-work-plugins repository, has Claude respond to your short description with a summary of one paragraph or less. That summary notes the project context in which the problem arose, rephrases the problem to bring out its core essence, and raises additional questions that seem important to discuss. Claude then asks, however briefly you care to answer, for your project's overall goal (if the two of you have not already talked about it), what exactly went wrong, and your current ideas for fixing it.